The file `partner-built/zoom-plugin/skills/oauth/references/granular-scopes.md` in the `anthropics/knowledge-work-plugins` GitHub repository is the granular OAuth scopes reference of the Zoom plugin, a Claude plugin for planning, building and debugging Zoom integrations. Its Zoom Contact Center tables for Inboxes, Logs, Messaging, Notes, Operating Hours and Queues pair each API endpoint with a scope. Those scopes generally follow this shape:

```
contact_center:<action>:<resource>:admin
```

The action is `read`, `write`, `update` or `delete`, and in one case `patch`.